**Q: During an uplift, can verification catch deleted or watered-down tests, or behavior changes nobody tested?**

Partly. For an uplift, a move to a newer version of the same technology, the code-modernization plugin's `modernize-verify` command for Claude Code compares the test files of the legacy code and the working copy and lists what was removed, added or changed. A removed file, or more than a quarter changed, is a gap for a person to review. It can detect only that files changed, and it cannot detect weakened assertions.

It also checks `DELTA_CATALOG.md`. Every delta marked Behavioral-silent needs a test in the working copy that names its site's file. Any such delta without one is listed, with the advice to add a characterization test at that site.